**My card is about to expire. How do I put a new one on my Claude Ultra subscription, and when does it start getting charged?**

If you bought Claude Pro, Max, or Ultra on the web, open Settings > Billing and click "Update" next to your default payment method. Enter the new card details, then click "Update" again to save. The same form is where you edit your billing details.

The new card becomes your default payment method and is charged the next time the subscription renews. Your previous card stays saved until you remove it. For a subscription bought through Claude for iOS or Claude for Android, change the payment method in your app store account.